Nobody deployed anything, yet a recipe app's meal-plan agent started formatting its output differently this morning. A colleague had uploaded revised instructions an hour earlier.

Those instructions are a custom Agent Skill, a folder of instructions, scripts and resources referenced in the `container` parameter of a Messages API request. The app's request never set `version`. On the Claude API, leaving `version` out or setting it to `"latest"` makes requests use the Skill's newest version. An upload from anyone in the workspace then changes at once what production agents run.

During development that is useful, because each iteration is picked up automatically. This Python `container` value suits a development setup:

```python
container = {
    "skills": [
        {
            "type": "custom",
            "skill_id": "skill_01AbCdEfGhIjKlMnOpQrStUv",
            "version": "latest",
        }
    ]
}
```

The production agent should instead name a specific version ID in that field.